**How to return a tool result later on the Claude Messages API**

Async tools are a feature of Anthropic's Claude API that lets an app report a tool as still running and deliver its result afterward. With Claude Opus 4.8 and newer models, this means Claude can keep working while it waits for tools instead of stopping for each one. The steps below apply to the Messages API and to tools that you define yourself.

1. **Add the wait tool.** Include `wait_20261101` in the request's `tools` list. It gives Claude a way to wait when it has nothing else to do.

2. **Receive the tool call.** Claude calls one of your tools, and your app starts the work.

3. **Reply that the work is in progress.** A tool result (`tool_result`) is your app's reply to a tool call. While the tool is unfinished, send a tool result that carries this marking:

```json
"status": "running"
```

4. **Let Claude continue.** Having been told that the tool is still running, Claude can carry on with other work, such as making its next tool call. If nothing else is left to do, `wait_20261101` is what allows it to wait.

5. **Send the final result.** Once the tool finishes, your app delivers the final result in a later message.

Async tools aren't available in batch requests, and some organizations and platforms don't have access to them.